**How the Scribe skill handles Zoom's credential naming drift**

The Scribe skill in the partner-built Zoom plugin for Claude (anthropics/knowledge-work-plugins) takes a position on the mismatched credential names in Zoom's docs. Those names include `API key` on the AI Services auth page, `SDK key` on the Build-platform credentials page, and `ZOOM_API_KEY` in quickstart code. The skill treats the differences as a portal/documentation naming drift issue. Its instruction is to verify the current credential labels in the Zoom developer UI before changing production code.